**Streamable HTTP as the replacement for an older MCP transport**

Streamable HTTP is the Model Context Protocol (MCP) transport to move to when leaving the transport that was deprecated in specification revision 2025-03-26, namely HTTP+SSE. New implementations SHOULD NOT adopt HTTP+SSE. Those already built on it SHOULD switch to Streamable HTTP before the first revision released on or after 2026-09-03, since from that revision onward HTTP+SSE is eligible to be removed from the specification.